**Q: I was assuming `allowedProviders` in Claude Code would also stop people from setting their own `HTTPS_PROXY` or using different cloud credentials. Is that covered?**

It isn't. The managed `allowedProviders` list (Claude Code v2.1.285 or later) decides which services a machine may reach Claude through, such as the Anthropic API or Amazon Bedrock. It also requires certain endpoint variables to match a value set in a managed `env` block. The list doesn't judge a cloud provider's credential and tenancy variables, and it doesn't judge the network path, which includes `HTTPS_PROXY` and certificate settings. With `["anthropic", "bedrock"]` as the list, for example, Claude Code refuses a session on an unlisted provider, but the list makes no decision about which proxy a Bedrock session uses.